**When Claude calls a tool too often after a model upgrade**

If tools or skills fire more than they should after a move to Claude Opus 4.5 or Claude Opus 4.6, look in the system prompt for forceful wording once added to get earlier models to use them. Rewrite "CRITICAL: You MUST use this tool when..." in an ordinary tone: "Use this tool when...". The cause is that both models are more responsive to system prompts than their predecessors. The symptom is called overtriggering, the opposite of the undertriggering that the old wording was meant to reduce.